Six financial lines are summarized side by side after a company reports: revenue, gross margin, EBITDA, operating profit, adjusted earnings per share (EPS) and GAAP EPS. Each gets four columns, headed `Reported`, `Our Est` (our estimate), `Consensus` and `Beat/(Miss)`. A second block, titled `KEY BUSINESS METRICS:`, lists placeholder metrics whose last column shows year-over-year change as `+X% YoY`. This layout is the template for Step 3, Extract Key Metrics, in the earnings-analysis skill that Anthropic publishes in the earnings-reviewer plugin of its financial-services GitHub repository.